**I'm wrapping the Claude Files API behind my own Go interface so I can mock it in tests. Which operations does the SDK expose that I should mirror?**

The Claude API Go SDK puts the Files API under `client.Files`, which has five methods: `Upload`, `List`, `Delete`, `Download` and `GetMetadata`.

Watch the name of the first one. Sending a file uses `Upload`; it is not called `New` or `Create`. It takes an `anthropic.FileUploadParams` struct:

```go
meta, err := client.Files.Upload(ctx, anthropic.FileUploadParams{
    File: anthropic.File(f, "upload_me.txt", "text/plain"),
})
```

In that call, `f` is the reader holding the file's contents. The Files API is out of beta, so these calls go through `client.Files` with no beta header, provided you are on SDK 1.65.0 or later.